Anthropic's example provisioning-automation policy for Claude Platform on AWS gives an IAM role five workspace abilities: create, read, list, update and archive. Inference actions such as `CreateInference` are absent from it. Its resource is `"*"` instead of a workspace ARN. Two of the listed actions, `CreateWorkspace` and `ListWorkspaces`, are account-scoped and require that wildcard, since a workspace ARN has no effect on them.